**Where to send usage and cost requests in Claude for Government**

Take the domain name from your organization admin portal's address: that is the host. For estimated cost, send a GET request to the path ending in `/cost`; for token usage, use the one ending in `/usage`.

```http
GET https://<claude-for-government-host>/gateway-api/v1/organizations/analytics/cost
GET https://<claude-for-government-host>/gateway-api/v1/organizations/analytics/usage
```

Each request still needs its headers and query parameters. The portal shows the complete address, along with a sample curl command, under **Calling the Analytics API** on the **Settings > Admin API keys** page. These two paths make up the Analytics API, which is in beta.